**Two waiting calls, one user message**

A paused Claude API response may list two calls made from code, say `toolu_def456` and `toolu_xyz789`. The client answers both in a single user message, leaving neither out:

```json
{
  "role": "user",
  "content": [
    { "type": "tool_result", "tool_use_id": "toolu_def456", "content": "[{\"revenue\": 45000}]" },
    { "type": "tool_result", "tool_use_id": "toolu_xyz789", "content": "[{\"revenue\": 38000}]" }
  ]
}
```

Any later pause is handled the same way, with a `tool_result` for each call pending at that time. This repeated step is the continuation of programmatic tool calling, which works with code execution tool version `code_execution_20260120` or later.